# Design note: one Claude Desktop policy for a mixed macOS and Windows fleet

**Context.** The fleet runs Cowork (local mode), meaning local Cowork sessions in Claude Desktop, under the HIPAA configuration. A Claude Desktop policy is a group of settings that a device management tool places on every computer. It can confine sign-in to one organization, disable local MCP servers and desktop extensions, and keep session content out of Cowork monitoring events.

**Approach.** Start from Anthropic's sample, whose four keys and values are the same on both platforms. The delivery format differs. The sample writes every value as a string, so `false` and `[]` are strings too. The `x` pattern stands for the organization ID.

macOS uses a configuration profile for the `com.anthropic.claudefordesktop` preference domain:

```xml
<key>forceLoginOrgUUID</key>
<string>xxxxxxxx-xxxx-xxxx-xxxx-xxxxxxxxxxxx</string>
<key>isLocalDevMcpEnabled</key>
<string>false</string>
<key>isDesktopExtensionEnabled</key>
<string>false</string>
<key>otlpContentCapture</key>
<string>[]</string>
```

Windows uses registry values under `HKLM\SOFTWARE\Policies\Claude`:

```reg
Windows Registry Editor Version 5.00

[HKEY_LOCAL_MACHINE\SOFTWARE\Policies\Claude]
"forceLoginOrgUUID"="xxxxxxxx-xxxx-xxxx-xxxx-xxxxxxxxxxxx"
"isLocalDevMcpEnabled"="false"
"isDesktopExtensionEnabled"="false"
"otlpContentCapture"="[]"
```

**Scope.** The profile and the registry values above configure the Claude Desktop policy only. Claude Code's managed settings are a separate set, and they also apply to Cowork, so they need their own review in this rollout.

**Responsibility.** The sample is a recommended starting point. Deciding what the environment needs, and confirming that the configuration meets those needs, stays with the organization.